An illustrator named Rafael has animated his studio's mascot and wants it living on the little Claude desk pet in place of the text-drawn creature. He would also like a way back if it looks wrong on the small screen.

Anthropic's claude-desktop-buddy device accepts a custom GIF character instead of an ASCII pet. Rafael needs a character pack, which is a folder holding `manifest.json` and 96px-wide GIFs. He opens the Hardware Buddy window in the Claude desktop app (**Developer → Open Hardware Buddy…**, with developer mode enabled) and drags the folder onto the drop target. The app streams it over BLE (Bluetooth Low Energy), and the stick switches to GIF mode live.

If he changes his mind, **Settings → delete char** removes the character and reverts the stick to ASCII mode.